**Seeing the review level of organization-reviewed repositories**

The review level of a repository that gets reviewed through its GitHub organization became visible on December 1, 2026. The same view also began opening to repositories you add. Both behaviors belonged to the Repositories table found in Code Review settings, and both were reported among the improvements in Claude Code version 2.1.334.